Some edits in a Claude Haiku 5.5 migration swap an old value for a new one, but this edit is a deletion. Messages API code that came from any earlier Haiku model should stop sending its sampling settings. A reviewer checking a migrated request can look for three field names and confirm that none remains: `temperature`, `top_p` and `top_k`.